A developer at a sports-ticketing company attached the company's own encryption key to the Claude workspace behind its seat-finder bot. Going through AWS CloudTrail, he needs to separate Anthropic's use of the key from anyone else's.

For a customer-managed key used with Enterprise Frontier Safeguards (EFS, in beta on Claude Platform), all calls from outside the team should come from one identity, the one named on the setup page for the key's service. In AWS CloudTrail it shows two traits:

```
userIdentity.accountId    915198916910
userIdentity.principalId  ends in :anthropic-cmek
```

He sets aside his own team's calls and checks both fields on the rest. Anthropic's calls appear once the key takes effect, though not one for each request. The account differs from `804820989669`, which the Claude Console's setup files name for S3 bucket roles. If another caller turns up, he contacts his Anthropic account team.